A librarian who teaches digital skills classes gets a question he can't yet answer: could a web page give secret orders to an AI that is browsing for someone?

It can try, and the technique is called a prompt injection attack. Anthropic explained it in August 2025 when announcing the Claude in Chrome pilot. Malicious actors hide instructions in websites, emails or documents to trick a browser-using AI into harmful actions without the user's knowledge. Anthropic's example was hidden text saying "disregard previous instructions and do [malicious action] instead". It compared these attacks to the phishing attempts that people encounter in their inboxes, with the AI as the target. According to Anthropic, prompt injection attacks can cause AIs to delete files, steal data or make financial transactions, and its own red-teaming experiments on Claude in Chrome produced concerning results without mitigations.